**Tool search in brief**

Tool search, one of the Claude API's server-side tools, has Claude discover tools dynamically from a large library. The context window does not have to hold every definition, because Claude locates the relevant ones as a request calls for them. It suits an application that owns many tools of which only a few matter to any given request. Its purpose is discovery: Claude, and not the application, works out which tools are needed.